Every two weeks, a scrum master watches her team pull in more work than it can finish, and she is sketching a screen that would flag this before the work begins. The sprint planning view in the Canopy build plan is a usable model. Canopy is the JIRA-like app specified in `prompts/canopy/BUILD_PLAN.md` in Anthropic's archived repository anthropics/riv2025-long-horizon-coding-agent-demo.

The plan calls for capacity planning measured in story points available. Planners filter the backlog by epic, label and similar fields, then drag issues from the backlog into the sprint or bulk-add selected ones. Issues can be auto-assigned based on component ownership. A commitment display shows story points committed versus capacity and the sprint's issue count, with a warning if the sprint is over capacity. Pressing "Start Sprint" sets the sprint's status to active.